The anthropics/claude-code-playground pull request template lists nine kinds of material that a pull request must not contain, spread over two checkboxes in its pre-flight checklist. The first checkbox covers internal references, and the second covers secrets and data. The repository is a playground of Claude Code setups, skills and demos maintained by the Anthropic DevRel team. In `.github/pull_request_template.md` the two lines are:

```markdown
- [ ] No internal codenames, go-links, internal URLs, Slack links or employee-only docs
- [ ] No secrets, internal email addresses, customer data or internal metrics
```